**What is Recruiter BFF, and does it cost anything?**

Recruiter BFF, shortened to RBFF, is a job search plugin for job seekers that is listed in the Claude marketplace on claude.com. It costs nothing: the listing describes it as free. On the question of where a user's job search material lives, the listing says the plugin works "in plain files you own." One example is the plugin's application-tracker skill, which stores job applications in a plain CSV file inside the user's own folder.